**Q: A colleague says updating an agent in Claude Managed Agents overwrites it, so we should copy the old config somewhere first. True?**

Not true. In Claude Managed Agents (beta), the agent object is immutable per version. When an update changes the agent, such as a new system prompt, the platform creates a new version and leaves the existing version unmodified. In the Java SDK the change goes through `client.beta().agents().update(...)`, and the object it returns reports the new version through `version()`. You can see the history with `client.beta().agents().versions().list(agent.id())`. A session can also name a specific version when it is created:

```java
BetaManagedAgentsAgentParams.builder()
    .id(agent.id())
    .version(agent.version())
    .build()
```